# Walkthrough: reading a name conflict before acting on it

An engineer at a Claude Enterprise organization sends `POST /v1/organizations/plugins` to the Plugins API and receives status 409 with this body:

```json
{
  "type": "error",
  "error": {
    "type": "invalid_request_error",
    "message": "...",
    "details": {
      "error_code": "plugin_name_taken",
      "plugin_id": "plugin_01Hq3vX8kZcN2mB7pR4tY9wL"
    }
  },
  "request_id": "req_018EeWyXxfu5pfWkrYcMdjWG"
}
```

**Step 1: identify the conflict.** `plugin_name_taken` says that the marketplace already holds this name, and `details.plugin_id` points to the holder.

**Step 2: find out whose plugin it is.** Someone else might have made it. The engineer calls `GET /v1/organizations/plugins/plugin_01Hq3vX8kZcN2mB7pR4tY9wL` and reads `created_by`. If an API key created the plugin through the Plugins API, the field holds an `api_actor` with that key's `apikey_` ID, the same actor that the Compliance API Activity Feed attributes the write to. A `null` means that no creator is recorded.

**Step 3: choose.** The engineer uploads versions to that plugin only if it is the one they meant to update. If it is a different plugin, or if the error had no `plugin_id`, the upload needs another name.

**A neighbouring case.** The other 409 name conflict is `skill_name_taken`. It applies to a plugin in the library marketplace when one of its skills has the name of an organization skill, and `details.skill_name` names the skill. Renaming the plugin does not address it. The engineer can retry with an upload or version that has no skill of that name, or remove the organization skill in claude.ai.